The SEC Filings Data Extraction Reference of the 3-statement-model skill (model-builder plugin, Anthropic's anthropics/financial-services repository) says to identify a filing's reporting currency before extracting any data. It names three places to check: the cover page or header, the statement headers (e.g., "in thousands of U.S. dollars"), and Note 1, the Summary of Significant Accounting Policies. The model currency is then set to match the filing, including when the filing is not in USD, and documented in the Assumptions tab.